`custom_id` is the identifier that a developer assigns to each request in a Message Batch. It links a result back to the request that produced it, which matters because the Message Batches API makes no guarantee about result order. Every request in a batch needs a `custom_id` that no other request in that batch uses, and meaningful values make the matching easier.